**Getting a call to a tool that `tools` never listed**

A `claude-opus-5-6` response on the Claude Messages API can contain a call to a tool absent from the `tools` array:

```json
{
  "type": "tool_use",
  "id": "toolu_01A09q90qw90lq917835lq9",
  "name": "db_query",
  "input": {
    "sql": "SELECT COUNT(*) FROM orders WHERE shipped_at::date = CURRENT_DATE - 1"
  }
}
```

To make that possible in the Python SDK, call `client.beta.messages.create` with `betas=["inline-tools-2026-09-15"]`, leave at least one tool without `defer_loading: true` in `tools`, and append the message below to `messages`. The tool becomes callable from that position on. The wrapper that carries it is the beta `tool_definition` object, nested in a `tool_addition` block.

```python
{
    "role": "system",
    "content": [
        {
            "type": "tool_addition",
            "tool": {
                "type": "tool_definition",
                "definition": {
                    "name": "db_query",
                    "description": "Run a read-only SQL query against the analytics database.",
                    "input_schema": {
                        "type": "object",
                        "properties": {"sql": {"type": "string"}},
                        "required": ["sql"],
                    },
                },
            },
        },
    ],
}
```